# Design note: a weekly document sweep with Claude Tag

**Problem.** New documents land in the team's shared folder every week, and each one has to pass the same review checklist. Someone currently has to remember to request the check.

**Decision.** Schedule the review with Claude Tag, which takes requests through an `@Claude` mention in Slack and reads documents from a tool connected to the channel. One message in the review channel sets it up:

```text
@Claude every Monday at 9am Pacific, check the shared folder for documents added in the past week, review each against the review checklist, and post the findings here.
```

**Why the message says "Pacific".** Schedules in Claude Tag run in UTC. The timezone therefore belongs in the text of the request.

**Where the checklist lives.** The team keeps it as a document Claude can read. Two places work: inside the connected tool, or linked in the Slack channel. The alternative, describing the checklist's contents again in channel memory, was rejected, since the recommended practice is to point Claude at the document itself.

**Access.** Claude can reach only the files that the connected account, the account behind the channel's connection, is able to see in that tool. If a Monday sweep leaves out a document the team expected, the fix is to ask an admin to share that document with the connected account.

**Handling the output.** A person reads the findings before the team acts on them, with care proportional to the stakes of each document. For any finding that needs verification, the reader asks Claude in the same thread to show its work.